# Lookup table: from admin label to Compliance API setting name

Administrators know settings by their labels, while the Claude Compliance API identifies them by `name` in the `settings` array of `GET /v1/compliance/organizations/{organization_id}/settings`. Every setting in this table is Boolean.

| Admin label | Setting name | A true value means |
|---|---|---|
| Assign seat tiers to IdP groups | `sso_seat_tier_assignment_enabled` | Identity provider groups determine each member's seat tier. |
| Send a welcome email to new members | `scim_welcome_email_enabled` | Members added by directory sync receive a welcome email. |
| Enable memory for your team | `memory_enabled` | Claude remembers context from each member's own past chats. |
| Share projects | `project_sharing_enabled` | Members can share projects. |
| Public projects | `public_projects_enabled` | Projects can be shared with everyone in the organization. |
| Web search | `web_search_enabled` | Claude can search the web in chat and Cowork. |
| Interactive content | `third_party_interactive_content_enabled` | Claude can show maps, images and other visuals from third-party services. |
| Let Claude work across apps | `work_across_apps_enabled` | Claude can carry context between apps such as Excel and PowerPoint. |
| Message the Anthropic team | `support_contacts_enabled` | Designated members can reach Anthropic's support team when the AI support agent cannot help. |
| Always include admins and owners | `support_contact_always_include_admins_owners` | Admins and owners are automatically among the members who can contact support. |

Two rows have scope exceptions. The memory setting does not apply to searching past chats, and the web search setting does not apply to Claude Code.

A returned value can differ from the admin console's configuration, because the endpoint reports the state after all policies are applied.